A researcher at a consultancy could not open the Claude projects she owns, and then one day she could again. Her manager asks support to confirm when she got them back.

The Claude Compliance API has a dedicated activity type for this, `owned_projects_access_restored` (the `OwnedProjectsAccessRestored` object), which records that access to owned projects was restored. It is returned by `GET /v1/compliance/activities`.

Each such activity includes an `actor`. It may also include `user_id`, the tagged ID of the member whose access to their owned projects was restored. That field is optional and nullable, and it is filled in only when the member is known, so support can't count on matching every record to a person. The optional `created_at` field shows when the restoration happened.